**Can I paste the HuggingFace download example from the scArches guide and run it as is to get an atlas model?**

Not as written, because the repository name is a placeholder. The scArches guide in the scvi-tools skill of Anthropic's bio-research plugin shows this pattern for fetching a public atlas model from the HuggingFace Model Hub:

```python
from huggingface_hub import hf_hub_download

model_dir = hf_hub_download(
    repo_id="scvi-tools/model-name",  # Replace with actual repo
    filename="model.pt",
    local_dir="./downloaded_model/"
)

atlas_model = scvi.model.SCANVI.load(model_dir)
```

`scvi-tools/model-name` has to be replaced with an actual repo. The call requests the file `model.pt` into a local directory, and the returned value is passed to `scvi.model.SCANVI.load`, which loads it as a scANVI model, the type the guide uses for transferring cell type labels.